A platform engineer runs several helpers at once in Claude Code. The one marked blue is almost invisible against his navy terminal, and he is about to edit its definition just to pick another color.

He can instead change what blue looks like. Claude Code shows each subagent and parallel task in one of eight named colors so they can be told apart in the transcript. A custom theme sets them with tokens named `<color>_FOR_SUBAGENTS_ONLY`, where `<color>` is `red`, `blue`, `green`, `yellow`, `purple`, `orange`, `pink`, or `cyan`. A subagent with `color: blue` in its definition is drawn using the `blue_FOR_SUBAGENTS_ONLY` value, so he overrides that token in a JSON file in `~/.claude/themes/`:

```json
{
  "name": "Navy",
  "base": "dark",
  "overrides": {
    "blue_FOR_SUBAGENTS_ONLY": "#93c5fd"
  }
}
```

With Navy selected in `/theme`, the subagent keeps `color: blue` and appears in the lighter shade.